Staff who never open Claude Code still leave activity that a Claude Enterprise organization can measure by person and by day. Someone working in chat shows up through messages, conversations, files, projects, and artifacts. A colleague using Chat and Cowork unified shows up through Cowork sessions and chat activity. These daily figures, together with ones for Claude Code and other Claude products, make up the user activity data of the Claude Enterprise Analytics API.